A contractor fixed a typo in his client's Claude for Office add-in manifest, re-uploaded the file, saw no complaint, and waited a week. Nothing changed for anyone. The `debug` command of Anthropic's claude-for-msft-365-install plugin names a cause worth checking: M365 Admin Center silently ignores re-uploads that carry the same `<Version>`. A fix uploaded without bumping the fourth segment of that version number never takes effect, and no error announces it.

To confirm, he opens M365 Admin Center → Integrated apps, selects the add-in and reads the listed version, which is what Admin Center is serving. If his corrected file has the same `<Version>` as the earlier upload, the fix never took. He then raises the fourth segment in the manifest and uploads it again.